**Three names in a Go MCP toolset, and where each one is used**

Configuring the Claude API's MCP connector, a beta feature that gives Claude the tools of a remote MCP server, involves several strings in the Anthropic Go SDK. Each plays a different part.

*The server's `Name`.* An entry in `MCPServers` is an `anthropic.BetaRequestMCPServerURLDefinitionParam`, which pairs a `URL` with a `Name`.

*The toolset's `MCPServerName`.* The `anthropic.BetaMCPToolsetParam` in `Tools` identifies its server through this field, and the value has to equal the `Name` above. A Go constant keeps the two from drifting apart.

*The keys of `Configs`.* These are names of tools, not of servers. `Configs` has the type `map[string]anthropic.BetaMCPToolConfigParam`, and each entry configures the MCP tool whose name is its key.

```go
const server = "my-server"

servers := []anthropic.BetaRequestMCPServerURLDefinitionParam{
    {URL: "https://mcp.example.com/mcp", Name: server},
}
tools := []anthropic.BetaToolUnionParam{
    {OfMCPToolset: &anthropic.BetaMCPToolsetParam{
        MCPServerName: server,
        DefaultConfig: anthropic.BetaMCPToolDefaultConfigParam{Enabled: anthropic.Bool(false)},
        Configs: map[string]anthropic.BetaMCPToolConfigParam{
            "search_tickets": {Enabled: anthropic.Bool(true)},
        },
    }},
}
```

This toolset is in allowlist mode, which means that only chosen tools are exposed. `DefaultConfig` switches the server's tools off, and the single `Configs` entry switches `search_tickets` on. The `servers` and `tools` values go into the `MCPServers` and `Tools` fields of a request sent with `client.Beta.Messages.New`.

Both kinds of name appear again in the response. A call to an MCP tool is an `anthropic.BetaMCPToolUseBlock` in `response.Content`, obtained with `block.AsAny()`. It has a `ServerName` field for the server, a `Name` field for the tool, and an `Input` field for what the tool was given.